**Q: My old shell profile exports `ANTHROPIC_WORKSPACE_ID`. Harmless to leave it there now that `ant` targets Claude Models on Google Cloud (Anthropic managed)?**

Remove it. When that variable is set, or when `--workspace-id` is passed, the `ant` CLI sends a header that this platform refuses. The names look close to the correct ones, but only the Google Cloud variants belong here:

```bash
unset ANTHROPIC_WORKSPACE_ID
export ANTHROPIC_GOOGLE_CLOUD_WORKSPACE_ID="wrkspc_..."
```

On the command line, replace `--workspace-id` with `--google-cloud-workspace-id`. On this platform the workspace ID travels in the request URL. Check scripts and aliases for the old flag too, and run the latest `ant` (1.43.0 or later).